# How to Prepare Tokens and Scopes for the Zoom Plugin's MCP Connectors

These steps follow the zoom-mcp runbook of the partner-built Zoom plugin for Claude, in Anthropic's knowledge-work-plugins repository. A scope is a named permission carried by an OAuth access token.

**Step 1. See which tokens are exported.** Run both commands.

```bash
echo "${ZOOM_MCP_ACCESS_TOKEN:+set}"
echo "${ZOOM_DOCS_MCP_ACCESS_TOKEN:+set}"
```

If either one returns nothing, export that token by following `concepts/oauth-setup.md` in the zoom-mcp skill.

**Step 2. Check the Zoom MCP token against its five minimum scopes.**

- `ai_companion:read:search` permits search across Zoom Meeting, Zoom Chat and Zoom Doc.
- `meeting:read:search` permits searching and viewing meetings.
- `meeting:read:assets` permits viewing a meeting's assets.
- `cloud_recording:read:list_user_recordings` permits listing all cloud recordings for a user.
- `cloud_recording:read:content` permits reading recording content.

**Step 3. Check the Zoom Docs MCP token against its two minimum scopes.** The first, `docs:write:import`, covers creating a new file by import. The second, `docs:read:export`, covers reading file content in Markdown format. Neither list applies to Zoom Whiteboard, which uses its own scope set, described in `whiteboard/SKILL.md`.

**Step 4. Restart after fixing a missing token.** The error `-32001 Access token is required` likely means that the token environment variable is missing or empty. The runbook's remedy has two parts: export `ZOOM_MCP_ACCESS_TOKEN`, and then restart Claude Code. The plugin's README shows the form of the export:

```bash
export ZOOM_MCP_ACCESS_TOKEN="your_zoom_user_oauth_access_token"
```